Negotiated terms only start reducing a Claude Platform on AWS bill once they are accepted, because earlier usage cannot be discounted after the fact. To learn the terms, contact your Anthropic account representative. During sign-up on the product's service page, the AWS Console checks whether your account has an associated offer and, if so, prompts you to accept it in AWS Marketplace. This arrangement is called a private offer.